Before Claude produces any JSON, the Claude API has to compile the JSON output schema attached to a structured outputs request. At times the API is occupied with compiling schemas, and the request is then rejected at that early stage, with Claude not having run. The developer's move is to send it again later. In logs and error handlers, this condition shows up as status 529 with the error type `overloaded_error`.